# Checklist: is my Claude Code plugin still usable after an install problem?

An install problem in Claude Code can leave a plugin in several states, and the wording of the message tells you which one applies.

**After `Could not move the new copy of this plugin version into <path>`**

This message means Claude Code couldn't place the freshly downloaded files in the version's plugin cache folder. Look for the sentence about the earlier copy:

| Wording in the message | State of that plugin version |
| :- | :- |
| `The previously installed copy was moved back` | Still installed |
| `had to be removed first` | Not installed until an install succeeds |
| `was not moved back` | Not installed until an install succeeds |
| `could not be moved back` | Not installed until an install succeeds |
| No sentence about an earlier copy | There was no earlier copy, so it isn't installed yet |

**On Windows, when another program holds the installed copy**

The wording changes to say that the copy `could not be replaced` and `It was not replaced and the new copy was discarded`. You still have the version you had before.

**When the message includes `Left on disk`**

The folders in that list were set aside inside the plugin cache. You can leave them alone, because the next install of that version or a plugin cache cleanup clears them.

**When the plugin declares dependencies**

An unsatisfied dependency has two possible outcomes. The install can be refused, in which case the refusal is the install's error message. The plugin can also install and stay disabled, and then the **Errors** tab in `/plugin` shows the problem when the plugin loads.